`docker compose restart mcp-proxy` is the last of three steps for putting your own MCP server behind the tunnel built in the MCP tunnels quickstart for Claude Platform (research preview). First add the server to `docker-compose.yaml`, or run it on the same Docker network. Next add a route for it in the proxy's configuration, `config/mcp-proxy.yaml`. Then restart the proxy container:

```bash
docker compose restart mcp-proxy
```